# Lecture notes: turning a general agent into a specialist on Claude Managed Agents

**The problem.** A general-purpose agent needs domain knowledge: how a team structures a report, which steps a workflow follows, which practices to prefer. A prompt can carry such guidance, but a prompt is an instruction at the level of one conversation, suited to a one-off task. Guidance that recurs would have to be sent again every time.

**The mechanism.** Claude Managed Agents packages recurring guidance as skills. A skill lives in the filesystem, bundles workflows, context and best practices, and is reusable. It loads on demand, which removes the need to repeat the same material across conversations.

**Two kinds.**

1. *Pre-built Anthropic skills* cover common document work in PowerPoint, Excel, Word and PDF. They are referenced by name, such as `xlsx`.
2. *Custom skills* hold an organization's own expertise. They are created through the Skills API and referenced by `skill_id`, with an optional `version`.

An entry of each kind looks like this:

```json
[
  { "type": "anthropic", "skill_id": "xlsx" },
  { "type": "custom", "skill_id": "skill_abc123", "version": "latest" }
]
```

**Two delivery routes.** Entries like those go in the agent's `skills` array. Alternatively, skills can be loaded from a GitHub repository that is mounted on the session.

**Activation.** By either route, the application does not have to invoke a skill. The agent uses one automatically when it is relevant to the task in front of it.